**Does a Claude Managed Agents agent come with built-in tools?**

*I've built tool loops before, and I figured I'd need to write my own shell and file-editing tools for Managed Agents too. Is that right?*

You don't have to write those. Claude Managed Agents (beta) has prebuilt agent tools, and the `agent_toolset_20260401` tool type enables them: bash, file operations, web search, and more. One entry in the agent's `tools` list is enough, as in this Python SDK call:

```python
from anthropic import Anthropic

client = Anthropic()

agent = client.beta.agents.create(
    name="Coding Assistant",
    model="claude-opus-5-6",
    system="You are a helpful coding assistant.",
    tools=[{"type": "agent_toolset_20260401"}],
)
```

File writes and bash commands then run inside the session's sandbox, while web search and web fetch run outside it. If the task has no use for a particular tool, the toolset's `configs` list can disable it individually.